Whether a Model Context Protocol (MCP) specification feature is deprecated, when it is removed, whether its timeline is extended, whether it returns to Active, and whether its removal is expedited all go through the governance decision process. Each of these decisions can be stopped by Lead Maintainer veto. The role that grants approval under MCP's Feature Lifecycle and Deprecation policy is Core Maintainer, while any contributor may propose a deprecation, extension or restoration through a sponsored Specification Enhancement Proposal (SEP).